**Q: I'm new to the TRES Finance plugin for Claude Code. How does Claude know what to look for when I give it a TRES report export?**

A: The plugin's `tres-report-analyzer` skill, which analyzes TRES report XLSX exports, includes a reference file called the Report Analysis Playbook, stored at `references/analysis-playbook.md` inside the skill's folder. The playbook holds a detailed analysis checklist for each TRES Finance report type. Its instruction to Claude is to identify the report type and then follow the checklist for that type. A Ledger Reconciliation export and an Asset Roll Forward export therefore get different treatment, each following a list of tabs, columns and figures written for that particular report.